A tunnel that starts rejecting MCP traffic right after a certificate was archived may have no non-archived certificate left. The Claude API's Tunnels API (research preview, header `anthropic-beta: mcp-tunnels-2026-06-22`) lets a caller archive even the final remaining certificate, and in that state the tunnel turns MCP traffic away. Adding a new certificate to the tunnel ends the rejection. The call that can produce this state is Archive Tunnel Certificate.